A deliverable that seems to be missing right after a Claude Managed Agents session turns idle may simply not be listed yet, since output files can lag that moment by a few seconds. Waiting briefly and repeating the request is the fix in this beta feature. No separate check on upload progress is needed, because an upload is complete as soon as the file shows up in the session's Files API list.